**Q: Claude API: how to see all telemetry destinations my org has? Can I narrow it by workspace?**

Use the list endpoint, which is a `GET` on the base path:

```
GET /v1/organizations/telemetry_destinations
```

It returns the organization's telemetry destinations, meaning the OpenTelemetry destinations registered with the Claude API, ordered newest first. Narrowing by workspace is possible too: the endpoint can optionally return only the destinations that cover given workspaces. That filter helps when you want to know which destinations cover a particular workspace without reading through every destination the organization has registered.